**How long did the 8,192-token output beta for Claude Sonnet 3.5 last? I need the start and end dates.**

It ran from July 15, 2024 to August 19, 2024. On July 15, Anthropic introduced outputs of up to 8,192 tokens from Claude Sonnet 3.5, which a request enabled with this beta header:

```
anthropic-beta: max-tokens-3-5-sonnet-2024-07-15
```

The date at the end of the header value matches the day it was introduced. On August 19, 8,192-token outputs left beta, and the header was no longer required from then on. Both announcements named Claude Sonnet 3.5 specifically, so neither the header nor the 8,192 figure tells you the output limit of any other Claude model.